Machine policy (`HKLM\SOFTWARE\Policies\Claude`), or the bootstrap server that machine policy names, is where both `sshClientPath` and `sshTransport` must come from before Claude Desktop on Windows lets a non-Microsoft OpenSSH client make an SSH remote session connection. Values in a user's own configuration file don't count, and neither do values under `HKCU`. Values from an admin console organization that a user's own sign-in points the device to are excluded as well.